Something broke in Yuki's game prototype after a string of requests to Claude Code. She suspects the second round of edits, but all the changes are blended together in one view.

The diff panel can isolate a single turn's edits. She opens it with `/diff`, which requires fullscreen rendering, a git repository, at least 110 columns, and Claude Code v2.1.287 or later. Once Claude has edited files, a `source` picker appears in the panel's header. Yuki clicks it and sees turns labeled `T1`, `T2`, and so on. She moves to `T2` with `Up` and `Down` and presses `Enter`. Choosing `Current` later returns her to the working tree.

Turn views come from Claude's file edits and not from git, so anything Claude changed through a shell command shows only under `Current`.